**Turning a rambling request into a stated task**

A person curious about rooftop solar might type to Claude, "I need to know about those things people put on their roofs that use sun - those solar panel things, I think they're called." That wording circles the topic and never says what Claude should produce. "Write three paragraphs about how solar panels work" names the action, the length and the subject. Claude Academy's course "Claude with Amazon Bedrock" uses this swap to illustrate the principle of being "clear".